**When an option set in code does not take effect in the TypeScript Agent SDK**

An application may set a key through an SDK option and find a different value in force. One explanation is that the same key is also defined by managed policy, since the TypeScript Agent SDK resolves that conflict in favor of the managed policy setting. Not every case resolves this way: passing `effortLevel` to `applyFlagSettings()` is an example of an exception to the managed value winning.